Reviewers of a structural-engineering study aid report that a few worked solutions don't match the reasoning level the developer requested. Those solutions all came from the backup model, and the logs show no error at all.

The backup runs through server-side fallback, the beta (header `server-side-fallback-2026-07-01`) that retries refused requests on the Claude API and on Claude Models on Google Cloud (Anthropic managed). When the fallback model doesn't support a given effort or thinking value, the API uses that model's default and reports no error. From outside, the setting looks ignored.

The developer fixes this by setting the field on that model's entry in `fallbacks`, choosing a value the fallback model supports. One exception applies to thinking: the type `between_tools` is rejected on an entry and can only be set on the request's top-level `thinking`.